**Valid `model` values for the Claude Messages API**

*Building a model dropdown. Which IDs does the Messages API support?*

The Messages API supports these twenty models, grouped by family:

- Fable: `claude-fable-5-2`, `claude-fable-5-1`, `claude-fable-5`
- Mythos: `claude-mythos-5-2`, `claude-mythos-5-1`, `claude-mythos-5`, `claude-mythos-preview`
- Opus: `claude-opus-5-6`, `claude-opus-5-5`, `claude-opus-5`, `claude-opus-4-8`, `claude-opus-4-7`, `claude-opus-4-6`, `claude-opus-4-5-20251101`
- Sonnet: `claude-sonnet-5-6`, `claude-sonnet-5-5`, `claude-sonnet-5`, `claude-sonnet-4-6`
- Haiku: `claude-haiku-5-5`, `claude-haiku-4-5-20251001`

Copy the strings exactly. Two of them, `claude-opus-4-5-20251101` and `claude-haiku-4-5-20251001`, end in a date, while the other eighteen don't. The chosen ID goes in the request's `model` field.